Two months after an acquisition, a deputy general counsel is preparing for a leadership meeting and needs to say what legal must finish by the three-month mark.

The integration-management skill in the corporate-legal plugin of Anthropic's claude-for-legal repository puts five legal-owned items in its standard Day 90 phase. Two are critical. The first is the Required Consents deadline: every consent named in the purchase agreement's schedule must be obtained or escalated, and the item's deadline comes from `pa_dates.required_consents_deadline`. The second is resolving Tier 3 contracts, those with change of control provisions.

Three are high priority: the entity rationalization decision, in which legal recommends whether to keep the acquired entity separate, merge it or dissolve it; documentation of benefits plan assumption or termination; and a secondary push on the consents still outstanding. The skill generates all five during `--init`.